While drawing an architecture diagram, Lucía, an infrastructure architect, labels the company's planned Claude Tag setup "nothing leaves our network", because sessions will run on in-house runners and send their traffic through an in-house proxy.

That label is wrong. The proxy is the self-hosted Agent Proxy, in public beta, which an organization runs in its own network to carry the outbound traffic of sessions in a self-hosted environment. It forwards requests from that network, but it doesn't keep session content from Anthropic. With or without the self-hosted Agent Proxy, what Claude reads and writes in a session reaches Anthropic, such as in the session's transcript.

For Claude Tag sessions, and for the sessions and routines they start, Anthropic can also keep network events for requests through the proxy, on a best-effort basis. Lucía's diagram should show both flows to Anthropic.